Test scenarios in Cucumber Studio can be reached by an AI assistant through three tools: `cucumberstudio_list_scenarios`, `cucumberstudio_get_scenario` and `cucumberstudio_find_scenarios_by_tags`. Project information has two tools of its own, named `cucumberstudio_list_projects` and `cucumberstudio_get_project`. All five belong to Cucumber Studio MCP, the Model Context Protocol server listed in the Claude plugin marketplace.